Being in the right AWS account isn't enough for Terraform to manage Claude Platform on AWS, and neither is having the right permissions in some other account. The Anthropic Terraform provider first needs credentials from the account you declared, and it stops if they come from elsewhere. Those same credentials also need certain permissions. In a block with `platform = "aws"`, the account is declared in `aws_account_id`, and the permissions are the ones in the platform's IAM policies.